`client.user_profiles.create()` in the Anthropic Python SDK creates a Claude Platform user profile, the record for one end customer, through `POST /v1/user_profiles`. That endpoint isn't idempotent, so this code leaves you with two separate user profiles:

```python
client = anthropic.Anthropic()

first = client.user_profiles.create(
    external_user_details={"reference_id": "cust-8f2a1c"},
)
second = client.user_profiles.create(
    external_user_details={"reference_id": "cust-8f2a1c"},
)
```

The repeated `reference_id` merges nothing. That field is only your own stable identifier for the end customer, and it carries no uniqueness requirement. Store the opaque `uprof_` value in `first.id` and reuse it instead of making the second call.